**Narrow custom tool, `always_ask`, or three-agent split**

A narrow custom tool, `always_ask` and the three-agent split are the recommended designs for a Claude Managed Agents (beta) agent that reads untrusted input and must also act.

- With the custom tool, your application runs the call, checks its input and holds the credential.
- With `always_ask` on the powerful tool, a person approves every call.
- With the split, one multiagent session has a lead agent that assigns tasks to a fetcher, which reads the web, and a writer, which changes files or records.

Agents in that session share the sandbox and vault credentials, so the split separates only tools and conversations.